Plugin authors who distribute to Claude Desktop on 3P should keep saved data outside the plugin's own folder, for example in the user's home folder. Local edits by users to plugin files are equally at risk. Both can disappear because the folders of every plugin from the same marketplace, the `marketplace.json` catalog that lists them, may be replaced on the device during a marketplace update.